**`targetRevision` for a new Claude Enterprise MCP tunnel release**

`targetRevision` is where the chart's digest goes when an Argo CD Application moves a Claude Enterprise MCP tunnel to a new release. This applies to Argo CD 3.1 or later. Earlier Argo CD versions use a different method: copy the verified chart to a registry that you control and that has immutable tags, then set the chart's exact version. In both cases, the chart is set only after the upgrade's checks pass.